CRED, a fintech platform in India, came to Claude Code in a second step. Anthropic's customer story reports that the company first saw success using the Claude API to help automate parts of its design automation suite. The team then went through testing to implement Claude Code, which is Anthropic's command line tool that lets developers delegate coding tasks directly from their terminal.